**Claude Code keeps showing me warnings about my installation and they're getting annoying. Can I just silence them?**

Setting `DISABLE_INSTALLATION_CHECKS` to `1` disables Claude Code's installation warnings, but check whether your case fits first. The variable should be used only when you are manually managing the installation location. On a standard installation it can mask real issues, so there you should leave it unset and keep the warnings visible. If you do manage the location yourself, set it in your shell before launching, shown here for macOS, Linux or WSL:

```bash
export DISABLE_INSTALLATION_CHECKS=1
claude
```

Adding the `export` line to `~/.bashrc` or `~/.zshrc` sets it for every session.